Section 7 of the GNU GPL v3.0, titled "Additional Terms", places a notice duty on anyone who adds terms to a covered work under it. The relevant source files must carry a statement of the additional terms that apply to those files, or a notice indicating where to find the applicable terms. Additional terms, permissive or non-permissive, may take the form of a separately written license or be stated as exceptions, and the requirement applies either way. The anthropics/skills GitHub repository reproduces this license for FFmpeg 7.0.2 in THIRD_PARTY_NOTICES.md.